A new analyst at a meal-kit company has three things to send this week: a revenue summary for leadership, a comparison of customer cancellations between quarters, and a query on how shoppers move toward checkout. She is unsure how to ask for a review of each.

The `/validate-data` command in Anthropic's Data Analyst plugin comes with example requests that fit:

```
/validate-data Review this quarterly revenue analysis before I send it to the exec team: [analysis]
```

```
/validate-data Check my churn analysis -- I'm comparing Q4 churn rates to Q3 but Q4 has a shorter measurement window
```

```
/validate-data Here's a SQL query and its results for our conversion funnel. Does the logic look right? [query + results]
```

The first reviews a quarterly revenue analysis before it reaches an exec team. The second checks churn while stating the known weakness, Q4's shorter measurement window. The third supplies a conversion-funnel query together with its results for a logic check.